Retry rules for the client-side fallback middleware belong to the middleware in the Claude SDKs, and they are listed in the Client-side fallback reference along with its names and options. Server-side fallback takes a different route: it is requested through the `fallbacks` field of a Claude API request, and that field has a separate set of rules. Both approaches serve the same goal on Claude Platform, which is having another model take over a refused request.